A museum's web developer, Claire, has gathered 30 real visitor questions to test an assistant built on the Claude API. Her instinct is to begin with a powerful model and downgrade later if the bill hurts.

The evaluation should run in the other direction, working up the model tiers by changing the `model` parameter:

1. Run the examples through Claude Haiku 4.5 (`claude-haiku-4-5`) first. If the quality holds, the choice is made, and she has saved a lot of money.
2. If the quality doesn't hold, step up to Claude Sonnet 5 (`claude-sonnet-5`).
3. Reach for Claude Opus 5 (`claude-opus-5`) only when the task needs it.

Haiku is the fastest and lowest-cost tier, and Opus is the slowest and highest cost of these three. Starting at the bottom lets Claire stop at the cheapest model whose answers she would put in front of visitors.